# FAQ: The Deprecation of Dynamic Client Registration in MCP

**What is Dynamic Client Registration?**
It is the OAuth 2.0 protocol defined in RFC7591. In the Model Context Protocol (MCP), it lets a client acquire an OAuth client ID with no user interaction.

**When was it deprecated?**
MCP deprecated it as of protocol version `2026-07-28`, through PR #2858.

**Can implementations still support it?**
Yes. MCP clients and authorization servers MAY support RFC7591. The option is included for backwards compatibility with earlier versions of the MCP authorization spec, and it stays available for use with authorization servers that do not support Client ID Metadata Documents.

**How long will it stay in the specification?**
At least twelve months after the release of revision `2026-07-28`, under the MCP feature lifecycle policy. After that it becomes eligible for removal. The twelve months are a minimum period and not a removal date.

**What should new implementations use?**
Client ID Metadata Documents (CIMD), in which the client ID is an HTTPS URL pointing to a JSON document of client metadata.

**How does an authorization server tell clients that it supports CIMD?**
It includes `"client_id_metadata_document_supported": true` in its OAuth Authorization Server metadata.

**Does a CIMD client need to register again when the authorization server changes?**
No. Its client ID is a self-hosted HTTPS URL that an authorization server resolves on demand, which makes the ID portable across authorization servers.